`tool_input`, a field in Claude Code's OpenTelemetry output, was narrowed in version 2.1.332. For text sent through SendUserMessage or through Cowork's message tool, the field now shows only how long the text is. The exception is when response logging is on, which is controlled by this environment variable:

```bash
OTEL_LOG_ASSISTANT_RESPONSES=1
```